**Worked example: from a 401 to an authorization URL in MCP**

A Model Context Protocol (MCP) client (version 2026-07-28) connects over HTTP to `https://your-server.com/mcp` with no valid token. The server answers with a challenge that points to its Protected Resource Metadata (PRM) document and names the scope it needs:

```http
HTTP/1.1 401 Unauthorized
WWW-Authenticate: Bearer resource_metadata="https://your-server.com/.well-known/oauth-protected-resource/mcp",
                         scope="mcp:tools"
```

The challenge names `mcp:tools`, so that is the scope the client should request. Had it named none, the client should have asked for everything in the PRM document's `scopes_supported`. With that field missing as well, it would omit `scope`.

Following the pointer yields the document below. Its `authorization_servers` list, which must have at least one entry, shows which authorization servers the MCP server trusts.

```json
{
  "resource": "https://your-server.com/mcp",
  "authorization_servers": ["https://auth.your-server.com"],
  "scopes_supported": ["mcp:tools"]
}
```

The client picks `https://auth.your-server.com` and fetches its metadata. That metadata may sit at an OAuth 2.0 Authorization Server Metadata (RFC 8414) URL or an OpenID Connect Discovery URL. Clients must support both and try them in the order that the MCP specification defines.

After the metadata passes its checks, and holding a client ID that the authorization server accepts, the client records the `issuer` and opens a browser at the `authorization_endpoint`. The request carries a PKCE `code_challenge` and the RFC 8707 `resource` parameter, set to the MCP server's URL. The line breaks here serve readability only.

```http
GET /authorize?response_type=code
    &client_id=https%3A%2F%2Fapp.example.com%2Foauth%2Fclient-metadata.json
    &redirect_uri=http%3A%2F%2F127.0.0.1%3A8090%2Fcallback
    &scope=mcp%3Atools
    &resource=https%3A%2F%2Fyour-server.com%2Fmcp
    &code_challenge=E9Melhoa2OwvFrEMTJguCHaoeK1t8URWbuGJSstw-cM
    &code_challenge_method=S256
    &state=af0ifjsldkj HTTP/1.1
Host: auth.your-server.com
```